**The four phases of Skill 8, in order**

Skill 8 (Integration and Synthesis), part of the scientific-problem-selection skill in the Bio-Research plugin, moves through four phases.

**Phase 1: Gather your skill outputs.** The researcher collects the documents completed earlier: the Problem Ideation Document (Skill 1), Risk Assessment Matrix (Skill 2), Impact Assessment Document (Skill 3), Parameter Strategy Document (Skill 4), Decision Tree Map (Skill 5) and Adversity Playbook (Skill 6). The Problem Inversion Analysis (Skill 7) is added if applicable.

**Phase 2: Create a narrative arc.** The project's story is built in five parts:
1. Setting: what the field knows, the gap or opportunity, and why it matters.
2. Problem Statement.
3. Your Approach: what is novel, and how the optimization function (Skill 3's account of why the problem matters) shapes the approach.
4. Strategy: fixed versus floating parameters, decision points, risk mitigation and adversity contingencies.
5. Why You: competitive advantage, lab expertise, passion and alignment, timeline and resources.

**Phase 3: Prepare communication formats.** The story is shaped into versions for presenting, reading and pitching.

**Phase 4: Write the integration document.** This complete project plan has five sections. Problem Selection Rationale comes first. Risk Management holds the assumption analysis table, go/no-go experiments, a timeline with checkpoints and mitigation strategies. Execution Strategy covers parameters, decision tree navigation, adversity response protocols and a project ensemble, meaning alternative paths. The Communication Plan follows, and Career Alignment closes the document with the project's fit to the researcher's trajectory, the skills and network it builds, and next steps after it.